# The life of a refused request under default routing

Follow one call to `beta/messages/create` that sends the beta header `server-side-fallback-2026-07-01` and this field:

```json
{ "fallbacks": "default" }
```

The field turns on server-side fallback, a beta on the Claude API and on Claude Models on Google Cloud (Anthropic managed). The header by itself has no effect, because a request that omits `fallbacks` never falls back.

**The trigger.** The requested model runs first. Nothing else happens unless a safety classifier refuses, since that is the only event that starts a fallback. A refusal in a category excluded from server-side fallback goes straight back to the caller. The same rule ends a named list: the API stops trying models once the requested model or a listed one refuses with an excluded category.

**The choice.** With `"default"`, the category of the refusal determines the next model. Anthropic defines this routing per model and may change it. No entry exists to hold settings, so a developer who wants to control them names models in a list.

**The handover.** The new model keeps server tools, the MCP connector, and the advisor tool, and it can call them. Compaction and context editing continue, although a declined summary doesn't fall back. Three things are lost. A prompt cache belongs to a single model, so the first model's cache goes unread. Preserved thinking blocks that the new model can't read play no part in its answer. Images from MCP tools are omitted without an error.

**The end.** Default routing goes one level deep, so a second refusal becomes the response. The field's scope is this one request, and model calls made by your own tools aren't covered by it.